A business development rep at a logistics startup, Hannah Lin, builds her prospect lists with outside company-data services. Her employer pays for Lusha and is weighing Crunchbase or Clearbit as a second subscription. Before voting, she checks what Anthropic's sales plugin already supports.

These services sit in the plugin's data enrichment category, which has the shared placeholder `~~data enrichment`. The plugin includes five servers there: Clay, ZoomInfo, Apollo, Lusha and Crunchbase. Clearbit appears as the one other option.

So Lusha and Crunchbase are both included, while Clearbit would mean connecting a server herself. Either choice is workable, because the plugins in Anthropic's knowledge-work-plugins repository describe their workflows by category: `.mcp.json` pre-configures particular MCP servers, and any MCP server in the same category can be used.